Priya, a graduate student in astronomy, learned much of her Python by letting Claude Code explain its choices while it edited her telescope data scripts. That teaching mode came from Claude Code's Explanatory output style, which is now deprecated. She wants to know whether the behavior still exists in some form.

It does, as the Explanatory Output Style plugin. Anthropic keeps the plugin in the folder `plugins/explanatory-output-style` of its GitHub repository `anthropics/claude-plugins-official`, the home of Anthropic's own plugins. The plugin recreates the deprecated Explanatory output style as a SessionStart hook, meaning that it injects additional context at the start of every session. Priya therefore gets the explanations by installing a plugin, where she once chose a setting. The plugin's README warns that she should install it only if she accepts the token cost of its additional instructions and output.